Priya is writing a one-page handout for new hires at a real estate office. She wants to list everything the office's Claude plugin for GoHighLevel leads can be asked to do, using the exact names.

The plugin, Lead Follow-Up for GoHighLevel from MakeBox, includes six skills, each a named capability with a description of when to use it:

- `check-follow-up-results` shows what was delivered, what failed and who wrote back.
- `find-waiting-leads` finds leads waiting for an answer.
- `more-gohighlevel-tools` reads or changes other parts of GoHighLevel.
- `revive-quiet-leads` writes a short message to leads who stopped answering.
- `set-follow-up-reminders` adds reminders as tasks on contacts.
- `write-follow-ups` writes, shows for approval, sends and checks an SMS or email.

Five of the six deal with lead follow-up, and `more-gohighlevel-tools` covers everything else that MakeBox can do in GoHighLevel.